**Q: My skill in the small-business plugin writes an .html file before publishing the artifact. Seems helpful to attach that file too, so the owner has a copy. Any reason not to?**

The artifact style guide in Anthropic's small-business plugin forbids it under the rule "One page, one deliverable." The HTML file written during the build is scaffolding. Publish the artifact (the rendered page) and stop: do not attach the file, surface it as a download or offer it alongside. An owner handed both has to work out which one is real, and the answer is always the artifact. Only a genuinely different format that the skill already promises may ship next to it, such as an XLSX workbook, a DOCX redline or a PDF packet.